Someone who keeps payment, subscription or accounting records in Stripe, QuickBooks, PayPal, Xero, Chargebee or Braintree, and who wants to report on them from a Claude conversation, can do so through Windsor.ai. The Claude marketplace carries a plugin for this purpose, built by Windsor.ai itself, under the name Windsor.ai for Finance.